A Markdown export is an optional extra when you move memory from another AI service into Claude. If your current service supports generating files, you can ask it to export your memory as a Markdown file and save that copy for your records. The import itself still works by pasting the exported text into the text box in Claude's import flow.